# Code Recipe: A Startup Check for Web Fetch Model and Hosting Support (Python)

An application that lets operators choose a Claude model can verify at startup that the model supports the web fetch tool, which retrieves webpages and PDFs from URLs. The plain Python below encodes the supported model IDs and one hosting rule.

```python
WEB_FETCH_MODELS = {
    # Fable
    "claude-fable-5-2", "claude-fable-5-1", "claude-fable-5",
    # Mythos
    "claude-mythos-5-2", "claude-mythos-5-1", "claude-mythos-5",
    "claude-mythos-preview",
    # Opus
    "claude-opus-5-6", "claude-opus-5-5", "claude-opus-5",
    "claude-opus-4-8", "claude-opus-4-7", "claude-opus-4-6",
    "claude-opus-4-5-20251101",
    # Sonnet
    "claude-sonnet-5-6", "claude-sonnet-5-5", "claude-sonnet-5",
    "claude-sonnet-4-6",
    # Haiku
    "claude-haiku-5-5", "claude-haiku-4-5-20251001",
}

def web_fetch_tool(model, foundry_hosted_on_azure):
    if model not in WEB_FETCH_MODELS:
        raise ValueError(f"{model} is not a web fetch model")
    version = "web_fetch_20250910" if foundry_hosted_on_azure else "web_fetch_20260318"
    return {"type": version, "name": "web_fetch"}
```

The set holds three Fable models, four Mythos models, seven Opus models, four Sonnet models and two Haiku models. The dated IDs, `claude-opus-4-5-20251101` and `claude-haiku-4-5-20251001`, are written with their date suffix.

The hosting flag exists because of Microsoft Foundry. Deployments hosted on Azure accept only the basic version, `web_fetch_20250910`, which has no dynamic filtering, response inclusion or cache bypass. Foundry deployments hosted on Anthropic support all versions, including the latest, `web_fetch_20260318`.

Two conditions are not encoded. The first is the platform. Web fetch is stable on the Claude API, Claude Platform on AWS, Claude Models on Google Cloud (Anthropic managed) and Microsoft Foundry, but for `claude-mythos-preview` it is available on the Claude API and Microsoft Foundry. The second is dynamic filtering, in which Claude runs code to trim fetched content before it enters context. That feature requires a Claude 4.6 or later model or Claude Mythos Preview.